A solo plaintiff's attorney has a few minutes between client calls and wants working litigation help today, without a long questionnaire.

The litigation-legal plugin in Anthropic's claude-for-legal repository offers a short route. Its `/cold-start-interview` skill opens with what it calls a fork-first preamble: 3-4 short lines that ask the user to choose quick or full setup before the interview begins.

Quick setup takes about 2 minutes. It captures his role (in-house, firm associate or solo), his practice setting, his side default (plaintiff or defense) and his active matter count. It also supplies working defaults for risk calibration, house brief style and privilege conventions. He would answer solo and plaintiff, give his matter count, and start working. The preamble notes that he can upgrade any time with `/cold-start-interview --full`.